Checking Whether a Plan Includes the Feature

Tobias, an electrician living in Ohio, heard from a friend that Claude could hide account balances on screen. He pays for a Claude subscription and wanted to know whether his plan and location qualify before he went looking for the option.

The feature is privacy mode, and it is not a separate product. It belongs to Personal Finance, which is in beta and offered on the Pro, Max, and Ultra plans in the US. Tobias's eligibility therefore depends on two things: being on one of those three plans and being in the US. Since he lives in Ohio, his plan decides the matter. If he is on Pro, Max, or Ultra, he can use Personal Finance and its privacy mode, which hides balances but leaves chats visible.